**New Claude Code plugin marketplace, installs failing. Where do I look first?**

Check two things in `marketplace.json`, because they cause most failed installs from a new marketplace.

The first is a relative `source` path written from the wrong directory. Claude Code resolves these paths from the marketplace root, the directory that contains `.claude-plugin/`, so a plugin in `my-marketplace/plugins/my-first-plugin` takes `"./plugins/my-first-plugin"`.

The second is a name mismatch. Each plugin has an entry `name` in `marketplace.json` and a separate `name` in its own `plugin.json`. If those differ and a user installs by the `plugin.json` name, Claude Code reports that the plugin isn't found in the marketplace. Compare the two values and make them identical.